`getRecordingClient()` is the method on a Zoom Video SDK for Web client that gives access to cloud recording. The Zoom plugin's video-sdk skill reference in anthropics/knowledge-work-plugins limits starting and stopping a recording to the host, the participant with role=1. The returned recording client has `startCloudRecording()` and `stopCloudRecording()`, and the main client emits `recording-change` when the status changes.

```javascript
const recordingClient = client.getRecordingClient();

await recordingClient.startCloudRecording();
await recordingClient.stopCloudRecording();

client.on('recording-change', (payload) => {
  console.log('Recording status:', payload.status);
});
```